`send-excel-data-to-wise` is a skill in the Paycor WISE Assistant plugin, and its description restricts it to a single setting: Claude for Excel. That is the Claude add-in running inside Microsoft Excel, with the workbook open and no file access. Within that add-in, the skill is used when the user wants to send data from the open workbook to WISE, Paycor's AI-powered assistant.